An AWS load balancer's built-in `*.elb.amazonaws.com` name cannot carry an operator's ACM certificate, so a Claude apps gateway deployed with the example Terraform module in anthropics/claude-code needs a hostname of its own. That name is the host in `gateway.yaml`'s `public_url`, and it should resolve privately for developers. Once the apply finishes, the operator creates an alias for it in a Route 53 private hosted zone, pointing at the ALB with the values from two Terraform outputs:

```bash
terraform output alb_dns_name
terraform output alb_zone_id
```